**Q: Honestly, I assumed the only way to use fewer Claude API credits was to send fewer requests. My tutoring app can't cut its traffic. Am I stuck?**

You have two options that leave the request count alone.

The first is prompt caching, the Claude API feature for context that repeats across requests. A tutoring app that includes the same course material or the same instructions in every call has exactly that kind of repeated context, and caching it lowers the credits consumed.

The second is model selection. Pick a model that fits each task instead of routing everything to one model out of habit. Sorting a student's question by subject and writing a detailed explanation are different jobs, so choose for each separately. Model choice is one of the two main drivers of monthly cost, along with how often the application runs.